**Where does Anthropic support send its replies? I have two Claude accounts.**

*I use a personal Claude account and a work one. I messaged support through the chat widget and closed the tab. Which inbox should I be watching?*

Check the inbox tied to whichever Claude account you were signed in with when you opened that conversation. Anthropic's support team replies to the email address on that account. If you started the chat while logged in to your work account, the answer goes to your work address. The same reply also shows up in the support messenger, the written chat you reach through "Get help," so closing the tab doesn't cause you to miss it. Answering the email continues the same conversation.